**Claude called two of my tools at once. How do I lay out the results so a per-round reminder stays in view?**

Put both results in one user message and the reminder after it. With turn-scoped system messages in the Claude Messages API (beta header `mid-conversation-system-clear-at-2026-08-21`), the end of `messages` looks like this:

```json
[
  {
    "role": "user",
    "content": [
      { "type": "tool_result", "tool_use_id": "toolu_02", "content": "..." },
      { "type": "tool_result", "tool_use_id": "toolu_03", "content": "..." }
    ]
  },
  {
    "role": "system",
    "clear_at": "next_user_message",
    "content": "Report failures before retrying."
  }
]
```

A `user` message directly after the system message returns a 400 error, so don't place the reminder between results. In a client-side loop, the next `tool_result` message clears this copy. Append a new copy after each such message and leave the earlier ones in place.